On the bus, a backend developer types `/resume` into the Claude mobile app, which is connected to the coding session on her home computer. It doesn't work. She tries `/claude-api` next, gets no further, and suspects a broken connection.

The connection is not the problem. Remote Control links the Claude mobile app or claude.ai/code to a Claude Code session running on her machine, and some commands are local-only. Commands such as `/resume` and `/claude-api` don't work when typed from mobile or web, so she has to type them in the local session.

One part remains available remotely: Claude can still load the `/claude-api` skill automatically while she works from mobile or web. Other commands, including `/compact` and `/context`, do work from her phone.